**Q: First time using an API key for anything. I was going to paste mine at the top of `client.rb` for the Ruby MCP client tutorial. Is that where it goes?**

No. The Ruby Model Context Protocol (MCP) client tutorial keeps the key out of the code, in a file called `.env`. Get your Anthropic API key from the Claude Console, then run these two commands in the project directory, substituting your real key:

```bash
echo "ANTHROPIC_API_KEY=your-api-key-goes-here" > .env
echo ".env" >> .gitignore
```

The first command writes the key to `.env` under the name `ANTHROPIC_API_KEY`. The second adds `.env` to `.gitignore` so that Git ignores it. Don't skip that step, because your `ANTHROPIC_API_KEY` must be kept secure.